`url`, `content` and `retrieved_at` are the three fields that describe a successful fetch by the web fetch tool, the Claude API tool that retrieves webpages and PDFs. They sit inside an object of type `web_fetch_result`, which is the `content` of a `web_fetch_tool_result` block. `url` holds the address that was fetched, `content` is a document block carrying the fetched material, and `retrieved_at` records when the retrieval took place.

```json
{
  "type": "web_fetch_tool_result",
  "tool_use_id": "srvtoolu_01234567890abcdef",
  "content": {
    "type": "web_fetch_result",
    "url": "https://example.com/article",
    "content": {
      "type": "document",
      "source": {
        "type": "text",
        "media_type": "text/plain",
        "data": "Full text content of the article..."
      }
    },
    "retrieved_at": "2025-08-25T10:30:00Z"
  }
}
```